**The "Connection dropped" API error**

The "Connection dropped" API error in Claude Code was improved in version 2.1.311 (October 26, 2026) to say where to look first. When a proxy or gateway is in use, the message points to it. Otherwise it points to the VPN or firewall. The improvement applied to the Anthropic API only, and Bedrock, Vertex and Foundry were unchanged.